**Okay, maybe a silly question: I want live meeting transcripts from Zoom, and WebSockets are the real-time option, so that's what I subscribe to, yes?**

Not for transcripts. The `setup-zoom-websockets` skill in the Zoom plugin for Claude warns against confusing Zoom WebSockets with RTMS, which stands for Realtime Media Streams. WebSockets deliver event notifications: meeting events and user events, like `meeting.ended` or `user.created`, that let your app react when something happens in Zoom. RTMS delivers media streams, meaning audio, video and transcripts, and the skill lists AI/ML and live transcription as its use cases. A WebSocket subscription can tell you that a meeting started, while the transcript of what was said is RTMS data.